**We put the current time in our system prompt and sometimes edit the instructions mid-chat. Could that be why our Claude cache keeps missing?**

Yes, both habits can break it. Claude's prompt cache reuses saved work only when a request begins with the same prefix, and a dynamic timestamp or ID in the system prompt can change across model calls. Anthropic advises keeping such volatile values out of the prefix. The recommended layout puts static context first, meaning the tool definitions and the system prompt, with the growing conversation behind it. For the mid-chat edits, Claude Platform lets you add a system instruction as a message mid-conversation instead of editing the system prompt, and doing it that way preserves the cache.